Before filing a ticket with her infrastructure team, a developer at an aquarium-supply shop wants a complete list of what to request. Her tank-care assistant runs on Claude Managed Agents, and she would like Anthropic to call her server when a session changes state.

That call is a Managed Agents webhook, registered in the Console under Manage -> Webhooks. Registration involves three fields:

| Field | Requirement |
|---|---|
| URL | HTTPS, port 443, with a publicly resolvable hostname |
| Event types | Chosen per `data.type` value, such as `session.status_idled`; only subscribed types are delivered |
| Signing secret | Starts with `whsec_`, 32 bytes, displayed a single time at creation |

Her ticket therefore asks for a public hostname serving HTTPS on port 443 and a place to keep a secret. The event types are her own choice, and she copies the secret into storage as soon as the Console displays it.